srt-proxy, the standalone HTTP proxy of Anthropic's Sandbox Runtime, treats a protocol violation in either direction as the end of its link to the decider, the process that rules on each request. Violations include a malformed frame, a verdict for an id nothing waits on, and a second `need_body`, the verdict that asks for a request's body. Every pending and later request is then answered 503, and the proxy shuts down. If the decider dies and its stream ends, pending requests get 503 and the proxy exits.